**So once I kick off a Ralph Loop session, I'm stuck waiting until it finishes or runs out of iterations?**

No, you can cancel at any time. The Ralph Loop plugin, which runs Claude repeatedly on the same prompt, provides a command for this:

```
/cancel-ralph
```

Left alone, a session started with `/ralph-loop` continues until Claude outputs the completion promise, the text set with `--completion-promise`, or reaches the iteration limit set with `--max-iterations`. The `/cancel-ralph` command is the manual way out, and you do not have to wait for either condition before using it. The plugin's listing in the Claude plugin marketplace states it briefly: "Cancel anytime with /cancel-ralph."